**Q: First time with Binder Gauntlet. Which of my own targets should I start with?**

None of them. The Binder Gauntlet guide says: "On your first run, bring nothing of your own." Use the public sample target described in `sample/README.md`, which is the IgV domain of human PD-L1 (UniProt Q9NZQ7, residues 18–132).

The sample includes a small public reference panel and four public Protein Data Bank entries:

- the domain alone
- its complex with PD-1
- its complex with an engineered high-affinity PD-1
- its complex with a therapeutic antibody fragment

The `target/` and `controls/` folders are built by the sample's fetch script.